**Q: The object I got back from creating a Claude Managed Agents agent has a `version` on it. Does that go anywhere when I start a session in Python?**

It can, though it isn't required. `client.beta.agents.create` returns a reusable, versioned agent, and the `agent` parameter of `client.beta.sessions.create` accepts two ways of referring to it. The short one is the ID alone, and the longer one is a dict with the ID and the version together:

```python
# ID only
agent=agent.id

# ID plus version
agent={"type": "agent", "id": agent.id, "version": agent.version}
```

In the dict form, `"type"` is the literal string `"agent"`, while `id` and `version` are read from the returned object. Both forms are valid, and both depend on the agent having been created before the session.